Atlassian Forge Skills is a plugin listed in the Claude marketplace. Its listing describes it as a Forge app builder skill bundle, and it has two parts: a set of skills focused on Atlassian Forge, and Forge MCP configuration. Both parts are aimed at Atlassian Forge workflows, so the plugin is meant for the work of building Forge apps.